**Q: I wrote my screenshot tool as a class field, `screenshot = async () => ...`. TypeScript compiles it happily, yet it's never called. What's going on?**

The arrow-function field is the cause. In the Anthropic TypeScript SDK, any computer toolset tool that your `BetaAbstractComputerToolset20260801` subclass (beta) doesn't override is sent to the API as `enabled: false`. A tool written as an arrow-function field compiles but is not detected, so it is treated the same way and goes out disabled. Write every tool as a method:

```ts
protected override async screenshot() {
  return { data: await this.backend.pngBase64() };
}
```

The same rule lets you leave out tools on purpose. If your backend has no support for `middle_click`, for instance, skip that override and the tool is sent as `enabled: false`.